**Reviewing RBAC for cma-dispatcher in direct mode, I see a `secrets` grant. Can it read the Secrets in my namespace with that?**

No. `create` is the only Secrets verb that cma-dispatcher holds on the direct path (`-claim-mode direct`). It writes each sandbox's nonce Secret once and can never read, change or delete one afterwards.

The nonce is a fresh per-sandbox value that the pod presents to prove its identity to the dispatcher. Only the pod's `fetch` container reads that Secret, through an env valueFrom. One side effect of having no delete verb is that the dispatcher can't clean these Secrets up itself, so each is garbage-collected through its ownerReference to its Sandbox. The claim path's Role (`-claim-mode sandbox_claim`) lists no Secrets verbs.